A paralegal-tools developer built an agent that hands each contract to a helper agent for review. The helper writes a detailed list of findings, but users only ever see a three-line digest.

In the Claude Agent SDK, such a helper is a subagent: a separate agent instance that the main (parent) agent spawns for a focused subtask. The parent receives the subagent's final report, but it may summarize that report in its own response. To keep the report word for word in the user-facing response, ask for that in the `prompt` parameter or the `systemPrompt` option passed to the main `query()` call.

```typescript
import { query } from "@anthropic-ai/claude-agent-sdk";

for await (const message of query({
  prompt: "Use the contract-reviewer agent, then show its report verbatim",
  options: {
    allowedTools: ["Read", "Grep", "Agent"],
    agents: {
      "contract-reviewer": {
        description: "Reviews contract files.",
        prompt: "List every finding in detail.",
        tools: ["Read", "Grep"]
      }
    }
  }
})) {
  if ("result" in message) console.log(message.result);
}
```